A technician looks after a meeting-room device that has no browser. The app on it was signed in to Zoom once with a short code, and she wants to know how to keep it signed in without asking someone to type a code every hour.

The zoom-oauth skill in the partner-built Zoom plugin (GitHub repository anthropics/knowledge-work-plugins) says that refresh in Zoom's Device Authorization flow works the same way as in User Authorization. The app trades its refresh token for a new access token with the `refresh_token` grant:

```bash
POST https://zoom.us/oauth/token?grant_type=refresh_token&refresh_token={REFRESH_TOKEN}

Headers:
Authorization: Basic {Base64(ClientID:ClientSecret)}
```

If the refresh token itself expires, the app restarts the device flow from Step 1 and requests a new device code:

```bash
POST https://zoom.us/oauth/devicecode?client_id={CLIENT_ID}

Headers:
Authorization: Basic {Base64(ClientID:ClientSecret)}
```

A user then signs in and allows the app again.